The Sales plugin is how Jared Sires scales the tools he builds with Claude Code across the Anthropic team he supports. He ships it with Claude Cowork, packaging skills and MCP (Model Context Protocol) connectors so that anyone can install them in minutes. Anthropic's June 5, 2026 article reported that roughly 80 percent of its sales org was using the plugin within months of launch. The remaining 20 percent were largely new hires, whom Sires considered the next challenge because the skills were built specifically to help people ramp faster.